**Authentication for Update Service Account (Claude API, beta)**

The Update Service Account endpoint, `POST /v1/organizations/service_accounts/{service_account_id}`, requires an OAuth access token that carries the `org:admin` scope. There are two ways to obtain such a token. One is a workload identity federation rule, and the other is this login command:

```bash
ant auth login --scope org:admin
```

Admin API keys are not accepted here, so a caller that holds only an Admin API key cannot update a service account, the named non-human identity that this endpoint edits.